**What a lost study device and a consent error have in common**

Losing the study drug or device, breaching confidentiality, and making an informed consent error that affects participant rights or welfare belong to one category of trial event. So do a run of similar adverse events pointing to increased risk, one serious injury nobody anticipated, a protocol deviation that raises participant risk, and a participant's complaint about research conduct that raises safety concerns. All seven are the listed examples of unanticipated problems in protocol Section 8.4 of the clinical-trial-protocol skill, published in Anthropic's anthropics/life-sciences repository.